Dictation on Claude Mobile treats audio and text differently. By default, once Claude for iOS or Android has converted a user's speech to text, Anthropic deletes the audio recording. The prompt itself is kept, saved as text in the user's chat history. Users on the Free, Pro, Max, and Ultra plans can depart from the default by choosing to share their recordings with Anthropic.